**Porting memory sync settings between SDKs**

Moving a self-hosted Claude Managed Agents (beta) worker from one language to another means converting units as well as names. An interval given in seconds belongs to Python's `memory_sync_interval`, milliseconds to TypeScript's `memorySyncIntervalMs`, and a duration to Go's `MemorySyncInterval`. The deletion setting carries over as `memory_sync_deletions`, `memorySyncDeletions` or `MemorySyncDeletions` respectively. Go reads both from `environments.EnvironmentWorkerOptions` and TypeScript from the options object, while Python takes them through the `client.beta.environments.work.worker()` factory or the constructor of `EnvironmentWorker`.